An organization that already holds an Anthropic commitment can put it toward a finance research platform sold on the Claude Marketplace. That platform is Rogo, which is powered by Claude. The option to apply a commitment depends on having an existing one, and the Marketplace page for Rogo tells buyers, "Contact our team to find the right path for your organization."